**Where application-side tool runs attach**

Yuki's booking tool makes traced database calls, and she wants them nested under the tool that triggered them. She also notices a few tool entries in a background worker that sit at the top level with nothing above them.

Anthropic SDK tool spans, such as `anthropic.custom_tool_use <tool>`, follow the application's OpenTelemetry context. The parent is the span that is current in the application when the tool starts. In the Messages tool runner, that is the `anthropic.messages.tool_runner` span. If no span is current, the tool span has no parent, which accounts for Yuki's top-level entries.

The children of an SDK tool span are the spans that the tool's code starts, so her database spans nest under the tool. To give the worker's tool spans a parent, she needs a span to be current when the tool starts.